Thirty thousand tokens was the point at which a sailing club's race-scheduling agent used to condense its history, set through `context_token_threshold` in the 0.x `anthropic` Python SDK. Version 1.x removes that client-side mechanism, the `compaction_control` argument, from `client.beta.messages.tool_runner()` in favour of server-side compaction, a beta feature. The old threshold normally carries over as the trigger's `value`, measured in input tokens.

The standard form, for an old threshold of 100,000:

```python
runner = client.beta.messages.tool_runner(
    ...,
    betas=["compact-2026-01-12"],
    context_management={"edits": [{"type": "compact_20260112", "trigger": {"type": "input_tokens", "value": 100_000}}]},
)
```

The club's number cannot be copied across as it is. The API minimum for the trigger is 50,000, so 30,000 has to be raised and written as `"value": 50_000`. That change is worth mentioning to whoever maintains the agent.